**Q: I assume there's no point starting prospect intake in Claude for Financial Advisors until I have the statements attached?**

That assumption is mistaken. The prospect-intake skill in Anthropic's Claude for Financial Advisors plugin does need the prospect's files eventually, but it treats a request with no documents attached as a normal starting point. The required input is the prospect's name. Step 1, called "Find the Files", has Claude ask you a single question up front: should it look for the prospect's files in your connected tools, or would you rather upload them in the chat? Claude is told to get the name either way, because both paths need it.